**Q: In practical terms, how should the Python request look if the PDF has to stay within Claude's HIPAA eligibility?**

Put the PDF inline in the Messages API request and skip the Files API. HIPAA eligibility for Claude's PDF support applies to PDFs sent inline through the Messages API, and PDFs sent through the Files API (uploaded, then referenced by `file_id`) fall outside it. Base64 encoding places the file's data in the request itself:

```python
import base64
import anthropic

with open("document.pdf", "rb") as f:
    pdf_data = base64.standard_b64encode(f.read()).decode("utf-8")

client = anthropic.Anthropic()
message = client.messages.create(
    model="claude-opus-5-6",
    max_tokens=1024,
    messages=[
        {
            "role": "user",
            "content": [
                {
                    "type": "document",
                    "source": {
                        "type": "base64",
                        "media_type": "application/pdf",
                        "data": pdf_data,
                    },
                },
                {"type": "text", "text": "What are the key findings in this document?"},
            ],
        }
    ],
)
```

A source written as `{"type": "file", "file_id": ...}` is the form to avoid in this case.